A price-tracking site for camera gear wants Claude to look at a product photo, fetch the maker's page and run a small calculation, for thousands of items. The developer assumes background jobs handle plain text only and plans a slow live loop for these.

That loop isn't needed. Requests in the Message Batches API can use all server tools: web search, web fetch, code execution, MCP connectors, advisor and tool search. Vision, system messages, multi-turn conversations and extended thinking are accepted too. Each camera item can be a single batched request that combines an image with web fetch and code execution.

The exception in tool use is async tools, which aren't available in batch requests. A request containing the `wait_20261101` tool, or `status` on a `tool_result` block, returns a validation error.